Keepers at a zoo look up feeding schedules through Claude. While preparing a second machine, the developer wonders whether it should generate its own certificate and get its own renewal job.

It should do neither. On a Claude Enterprise MCP (Model Context Protocol) tunnel deployed with Docker Compose, the first host is the one that was set up first. That host ran the setup component, unless the zoo uses its own server certificate. An added host uses the first host's server certificate and certificate authority (CA).

So the developer doesn't run setup on the added host and doesn't schedule renewal there. She copies `data/tls.crt` and `data/tls.key` from the first host, gives both owner `65532` and mode `0600`, and deletes any transfer copy. When setup issued the certificate, each new one is copied over from the first host.